Someone who wants Claude to find tickets in RT with a TicketSQL search, read a ticket's details and history, or add a comment or reply can do so through a marketplace plugin. The same plugin also handles creating new tickets, updating existing ones, and looking up queues and users. These capabilities belong to RT (Request Tracker), the MCP server that links Claude to a live RT instance.